`Anthropic.Mcp` is the separate C# package that holds the client-side MCP helpers, which convert between Model Context Protocol (MCP) types and Claude API types. The MCP client itself comes from a different place, the official `ModelContextProtocol` package on NuGet. A C# project that uses the helpers adds both:

```bash
dotnet add package Anthropic.Mcp
dotnet add package ModelContextProtocol
```